A developer building a recipe app on Claude wants a search for "quick weeknight dinner" to find "15-minute stir-fry", although the two share no words. She looks for an Anthropic model that turns text into vectors and finds none.

Anthropic does not offer its own embedding model. Embeddings are numerical representations of text that measure semantic similarity, and one provider is Voyage AI by MongoDB. Its recommended general-purpose models are:

- `voyage-4-large`: best quality
- `voyage-4-lite`: lowest latency and cost
- `voyage-4`: balanced performance

If she wants a middle ground between result quality and efficiency, `voyage-4` fits. With the `voyageai` Python package and `VOYAGE_API_KEY` set:

```python
import voyageai

vo = voyageai.Client()
result = vo.embed(["15-minute stir-fry"], model="voyage-4", input_type="document")
```

Anthropic advises assessing several embeddings vendors to find the best fit for the use case.